**Do a skill's shell commands run if the prompt is blocked?**

*One of our Claude Code skills embeds shell commands with the exclamation-mark syntax. If my prompt hook rejects `/deploy staging`, have those commands already executed by then?*

They have not. When a `UserPromptSubmit` hook, which runs on a submitted prompt before Claude processes it, blocks a prompt that is a skill or custom command, the command doesn't run. As a result, the shell commands that the skill injects with `` !`<command>` `` don't run either. Blocking the typed line `/deploy staging` at this event therefore stops both the command and its injected shell commands.